A `github_repository` resource mounts a GitHub repo in a Claude Managed Agents session (beta `managed-agents-2026-04-01`). In the raw HTTP code-review request it is an entry of the `resources` array on `POST /v1/sessions`, written with five fields:

```json
{
  "type": "github_repository",
  "url": "https://github.com/owner/repo",
  "mount_path": "/workspace/repo",
  "authorization_token": "ghp_...",
  "checkout": { "type": "branch", "name": "feature-branch" }
}
```

Four of the values are strings. `checkout` is the exception, an object with its own `type` and `name`, which here picks the branch `feature-branch`.